**Which option blocks which Claude mobile app**

To shut off work accounts in Claude for iOS and Claude for Android but leave Claude for Intune usable, an owner picks Block unmanaged apps. Shutting off Claude for Intune as well calls for Block all mobile apps. Leaving all three apps open to members is No restriction. These are the three choices under the Mobile app restriction setting, available on Team and Enterprise plans.